**Why the Sentry autofix server listens on loopback by default**

Binding to loopback, the local-only network address, is the default for the host server in the Sentry autofix quickstart (`managed-agents/sentry-autofix` in `anthropics/claude-quickstarts`). The README gives the reason: one route is unauthenticated and reveals what the process has been working on. Anyone able to reach it could read the list of fixes started by that process, each with the summary the Managed Agents session wrote. That unauthenticated route is the root path, `GET /`.